**Where did my Cowork Global instructions go? I opened settings after my app changed and the field isn't there.**

They moved. In the new Claude experience, which merges Claude Cowork and chat into a single entry point, the Cowork Global instructions setting is part of Instructions for Claude. Open Settings > Your Claude to find it, or Settings > Account if you have the older Settings layout.

Instructions for Claude holds preferences that apply to every conversation, so read through what is there and confirm it says what you want. The merged experience is available on Pro, Max, and Ultra plans, where it is rolling out in stages, and on Team and Enterprise plans where Chat and Cowork unified is turned on.